A developer building a code-review bot on Claude Managed Agents logs every edit that his backend makes to the bot's style-guide notes. The bot also edits those files itself while working, and none of that appears in his log.

The notes are in a memory store (public beta), a set of text files that persists across sessions. Attached to a session through `resources[]`, the store is mounted into the container as a directory, and the agent writes to it with ordinary file tools. Those writes are tracked too: an agent-side write to the mount produces a memory version, an immutable `memver_...` snapshot, with `operation` set to `"modified"`. That is the same value a host-side `memories.update` gets.

Listing modified versions from one session in the Python SDK surfaces them:

```python
for v in client.beta.memory_stores.memory_versions.list(
    store.id, session_id=session_id, operation="modified"
):
    print(v.id)
```